Groups in Claude Enterprise connect members to custom roles, and they belong to the parent organization, the organization that holds a company's linked organizations. Apart from groups, every member of a Claude Enterprise organization has a single organization role. Primary owner, organization owner, and user are examples of these roles. A Claude Enterprise organization is the kind for using Claude apps such as claude.ai.